**Q: When Binder Gauntlet's screen scores a marketed anti-PD-L1 antibody near zero, I take that as a flaw in the screen rather than in the drug. Fair?**

Yes. The Binder Gauntlet back-tests page calls the misses (KN035 and the variable regions, or Fvs, of atezolizumab and durvalumab) a blind spot of the screen for antibody-loop interfaces, "and not news about the antibodies." The screen combines ESMFold2 fast, ESMFold2 full and Protenix. Its blind spot is patchy rather than uniform: avelumab and BMS-936559 were built the same way, from structure entries of the same period, and the screen found both. Nothing at sequence level in the test explained which Fvs were found and which were missed.